**Adding a GitHub-hosted plugin marketplace, optionally pinned**

For a plugin marketplace kept in a GitHub repository, Claude Code needs only the owner and the repository name, each valid under GitHub's naming rules. Give them to `claude plugin marketplace add` as `owner/repo`, and Claude Code clones the repository and records a `github` source type. To pin the marketplace to a particular ref, append the ref after either `#` or `@`.

```bash
claude plugin marketplace add your-org/your-marketplace@ref
```